A chief operating officer at a mid-sized asset manager is listing which back-office teams might use AI. She has reached the group that talks to investors and raises capital, and she wants to know what work that group would hand over.

Anthropic's guide "The AI investment firm" addresses this in its back-office material on investor relations. It says investor relations and fundraising teams work with Claude on three kinds of work: drafting due-diligence questionnaires and investor letters, preparing for meetings, and producing materials. The guide breaks these into four main use cases. They are drafting questionnaires from a governed answer bank, drafting investor letters and quarterly commentary, building decks and factsheets, and preparing for meetings and handling investor requests. The officer can use those four as the headings for the investor relations entry on her list.